"Would your result survive if the people who left did badly?" A department head asks this of a junior statistician, who now has to plan checks on how missing outcomes could sway the trial.

The clinical-trial-protocol skill in Anthropic's anthropics/life-sciences repository lists five sensitivity analyses for missing data:

1. Complete case uses observed outcomes only, under the MCAR assumption.
2. Worst-case gives the intervention arm the worst outcome and the control arm the best, which is conservative.
3. Best-case reverses this, with intervention best and control worst, which is optimistic.
4. Tipping point identifies the assumptions that would change the conclusions.
5. Pattern-mixture models outcomes by missingness pattern, if missingness is potentially informative.

The worst-case and tipping point analyses speak most directly to the department head's question. The skill also has the sensitivity results and their impact on conclusions reported.